In the agent token that a self-hosted Claude Managed Agents server signs for MCP calls, the claim named `agent_id` is the same ID that the agent has in the API, such as `agent_011CYm1BLqPXpQRk5khsSXrs`. The receiving MCP server or gateway builds each agent's access rules on this claim and accepts a request only when a rule allows the value. A subagent has an ID of its own, so the receiver needs a rule for that ID too.